Running a plugin's own script every time Claude writes or edits a file in Claude Code takes a `PostToolUse` hook with the matcher `Write|Edit` and the type `command`. Nothing requires the script's folder to be called `scripts/`. That name is customary, and the hook finds the file by whatever path the command gives, starting from `${CLAUDE_PLUGIN_ROOT}`. Saved in the plugin's `hooks/hooks.json`, the definition reads:

```json
{"hooks": {"PostToolUse": [{"matcher": "Write|Edit", "hooks": [{"type": "command", "command": "\"${CLAUDE_PLUGIN_ROOT}/scripts/format.sh\""}]}]}}
```